To pass a way of working on to colleagues, a Claude user can teach it as a skill, record it and share it with the team. Extra abilities can be added ready-made as plugins from the marketplace, or built from scratch as custom plugins and MCPs, a category that includes local desktop extensions. Anthropic gathers these customization options under the heading "Make it yours" on its Claude product overview page.